**Log-before-run: the audit pattern for the bash tool**

Log-before-run describes the recommended audit pattern for the Claude API bash tool, whose commands the application executes in its own persistent shell. All commands are routed through a single wrapper. That wrapper writes the command to the log ahead of execution and writes the output once the command completes. The early entry is what makes the trail reliable: a command that hangs, or one that breaks the session, still leaves a record even though its output entry may never be written.